**One vocabulary of product names across analytics**

Anyone familiar with the canonical Cost & Usage product names will meet the same labels in the Claude API's organization analytics. There are five: `chat`, `claude_code`, `cowork`, `office_agent` and `chat_cowork_unified` (Chat and Cowork unified, which is Cowork's features inside claude.ai chat). Not every endpoint produces all five. A reader who wants `office_agent` activity broken down by surface looks at `office_metrics` on that row. All of these labels are values of the row field called `product`.